**The ad performance recap prompt for Claude Cowork**

The suggested ad performance recap prompt is copied into Claude Cowork with the campaign's working folder selected:

```
Analyze this campaign's ad performance and build the recap deck: what worked, what didn't, and what we change next time. Post a digest to the team Slack with the top three movers, and create a shared artifact I can refresh from the underlying data.
```

It asks for an analysis, a deck, a Slack digest and a refreshable artifact in a single request, and it works with or without the Marketing plugin.